The Zoom plugin, a partner-built Claude plugin in Anthropic's knowledge-work-plugins GitHub repository, includes a cobrowse-sdk skill with a guide titled "JWT Authentication". That guide says JWTs, the tokens used to authenticate with Zoom Cobrowse, should be generated server-side using the developer's SDK key and SDK secret. Its first guideline is a warning: "Never expose SDK secret client-side."